`request_too_large`, sent with HTTP 413, is the Claude API error for a request that exceeds size limits. It sits beside 400 `invalid_request_error`, which covers an invalid request format or invalid parameters. Both errors point at what the client sent, and neither is retryable. The request has to change before it can succeed: it must get smaller after a 413, or have its format or parameters corrected after a 400.